The `api-server` entry below is a Claude Code `.mcp.json` definition of an HTTP MCP (Model Context Protocol) server that draws on two environment variables.

```json
{
  "mcpServers": {
    "api-server": {
      "type": "http",
      "url": "${API_BASE_URL:-https://api.example.com}/mcp",
      "headers": {
        "Authorization": "Bearer ${API_KEY}"
      }
    }
  }
}
```

Claude Code builds the URL from the value of `API_BASE_URL` and appends `/mcp`. When `API_BASE_URL` is unset, the base is `https://api.example.com`, which gives `https://api.example.com/mcp`. The `Authorization` header carries the value of `API_KEY` after the word `Bearer`, and that reference has no default.